**Decision guide: where to look up the cost of Claude on Amazon Bedrock**

A developer who calls Claude through Amazon Bedrock's `bedrock-runtime` endpoint, which serves the `InvokeModel` and `Converse` APIs, can consult three pricing references. AWS publishes two of them and Anthropic publishes the third.

*To check prices on Bedrock.* Open the Amazon Bedrock pricing page, where AWS publishes pricing for Claude models offered on Bedrock. Its address is https://aws.amazon.com/bedrock/pricing/.

*To read AWS's documentation about pricing.* Go to the Bedrock pricing guide, which is part of the Amazon Bedrock user guide on the AWS documentation site. It is found at https://docs.aws.amazon.com/bedrock/latest/userguide/bedrock-pricing.html.

*To see Anthropic's side.* The Claude Platform documentation carries Anthropic's pricing details that are relevant to Bedrock under the title "Cloud platform pricing." It is available in addition to the two AWS references.

The two AWS resources have similar names, so the host name is a handy way to tell them apart. The pricing page lives on `aws.amazon.com`, while the pricing guide lives on `docs.aws.amazon.com`.

One further AWS link concerns a particular model. A reader who wants AWS's announcement of Claude Sonnet 4.5 on Bedrock should look for the blog post titled "Introducing Claude Sonnet 4.5 in Amazon Bedrock," which AWS published to introduce that model on the service.